SSH sessions on a greenhouse supplier's VM open in the home directory, and a junior admin there is about to paste maintenance commands for the containers that link the order-tracking server to Claude. He wonders whether his current location matters.

It does. The supplier runs MCP tunnels for Claude Platform (research preview) with Docker Compose, and the upgrade commands for that deployment are meant to be run from inside `mcp-tunnel/`, the deployment directory created at install time. This covers both upgrade tasks: rotating the tunnel token and renewing the server certificate. That directory holds `docker-compose.yaml` along with `config/` and `data/`, and the commands use relative paths such as `data/tunnel-token`, `data/tls.crt` and `data/ca.crt`.

So the first line of any maintenance session is the change of directory. A certificate renewal with programmatic access, for example:

```bash
cd mcp-tunnel
docker compose run --rm setup renew-cert --output=dir:/data
```